The Zoom Video SDK JWT payload, as written in the Next.js examples of the Zoom plugin (a partner-built Claude plugin in Anthropic's knowledge-work-plugins repository), has six fields. `app_key` holds the value of `ZOOM_SDK_KEY`, `tpc` holds the session topic, and `role_type` holds the requested role, falling back to 1. `version` is fixed at 1, and `iat` and `exp` are timestamps computed just before the payload is built.

```typescript
const payload = {
  app_key: process.env.ZOOM_SDK_KEY,
  tpc: topic,
  role_type: role || 1,
  version: 1,
  iat,
  exp,
};
```